An organization approved through Anthropic's Cyber Verification Program (CVP) to offer managed services or constrained products is bound by a partner addendum and by a set of requirements that supplement it. If the two disagree, the Anthropic Cyber Defender Partner Addendum wins. The supplementary rules can still add obligations or make them more specific, but they cannot lower what the customer owes under the Addendum. Those rules are the Anthropic Cyber Defender Program Requirements, whose version 1.0 is effective November 16, 2026.